Which credential lets a security information and event management (SIEM) pipeline collect attestation changes from the Security posture page? It needs a Compliance Access Key for Anthropic's Compliance API, and two conditions apply. The key has to cover the organization whose attestations are being tracked, and it has to carry one of two scopes, `read:org_audit` or `read:compliance_activities`. With such a key, the pipeline reads the changes from the Activity Feed, where they are recorded as activities.